**What replacement did Anthropic point people to when it deprecated Sonnet 3.5? Exact model IDs, please.**

The recommended target was Claude Sonnet 4.5, whose ID is `claude-sonnet-4-5-20250929`, for improved performance and capabilities. The deprecation notice of August 13, 2025 covered both Claude Sonnet 3.5 models:

- `claude-3-5-sonnet-20240620`
- `claude-3-5-sonnet-20241022`

It scheduled their retirement for October 28, 2025. Anthropic retired the Claude Sonnet 3.5 models on that date, and from then on all requests to them returned an error, so search your code for both IDs.